# Questions and answers: TTL, notifications and polling in MCP

**Why does the Model Context Protocol (MCP) have caching when it already has change notifications?**
Version 2026-07-28 of the specification supports caching for some results so that clients can reuse responses and avoid unnecessary re-fetching. Notifications, which a server pushes when something changes, complement caching, and both can coexist on the same server.

**Does a server need `listChanged: true` in order to send `ttlMs`?**
No. `ttlMs` is the time-to-live hint, given in milliseconds, and a server MAY provide it without advertising `listChanged: true` in its capabilities. The client then depends entirely on TTL-based freshness.

**What changes when a server offers both?**
The work is divided. Between notifications, the client can use the TTL to skip refetches it does not need. When a notification arrives, it serves as an immediate invalidation signal.

**If a server sends no list-change notifications, should the client refresh in the background each time the TTL ends?**
It SHOULD NOT. The TTL is not a polling interval. The intended pattern is lazy: the client checks freshness at the moment it needs the data and re-fetches only if the entry is stale. A `tools/list` result that expires while nothing uses it can stay untouched until the next access.

**Is polling forbidden, then?**
Treating the TTL as a trigger for automatic background refetches is discouraged, not banned. Implementations that choose to poll MUST apply both jitter and backoff.